**Q: My host process ran the API call for a Claude Managed Agents custom tool and now holds a JavaScript object. How do I get it back to the agent? As a `user.message`?**

Use the dedicated event type, `user.custom_tool_result`, sent through `events.send()`. In the TypeScript SDK:

```ts
await client.beta.sessions.events.send(session.id, {
  events: [{
    type: 'user.custom_tool_result',
    custom_tool_use_id: event.id,
    content: [{ type: 'text', text: JSON.stringify(result) }],
  }],
})
```

In this snippet, `event` is the allowed `agent.custom_tool_use` event that you're answering, so `custom_tool_use_id` receives that event's ID. `result` is your object. It goes through `JSON.stringify` so that it can travel as the `text` of a text content block.